**Timeline: how Lyft brought Claude into customer support**

Anthropic's case study of Lyft dates only the starting point, 2023. The later stages are listed here in the order in which they happened.

**2023: the inflection point.** Customer contacts to Lyft support were at an all-time high, and expectations were rising faster than the support experience improved. Riders and drivers waited 30 to 40 minutes to connect with an agent. In some instances, the agent they reached was handling three or four customers at the same time.

**Model testing.** Lyft ran comprehensive tests across multiple AI models. It checked how accurate the responses were and how well each model could take on the tone and persona of the Lyft brand. Elyse Hovanesian, Product Lead for AI in Support at Lyft, said: "In both of those cases, we found that Claude models were best for Lyft's needs."

**First rollout: drivers.** The team began with drivers, whose needs are complex and varied. Driver onboarding layers region-specific requirements on top of platform-wide policies.

**Expansion: riders.** Lyft then extended Claude to rider support. The work went past simple questions and answers into charge disputes, ride experiences and other issues that previously required a person to investigate.

**After adoption.** Lyft's human agents now handle one customer at a time instead of several chats at once. According to Anthropic's case study, they say they can see a real career path at Lyft.